**Q: Once a subagent in Claude Managed Agents has reported back, what does the lead use to ask it a follow-up? And how does it know who's on the team at all?**

Two delegation tools cover this, and the platform supplies both to the coordinator's thread (its own context-isolated event stream) automatically. `list_agents` shows the roster, the set of agents it can delegate to. `send_to_agent` gives a roster member a task or sends it a message, which is what a follow-up is.

Threads in a multiagent session (beta) are persistent, so a subagent called earlier retains its prior turns. Because the coordinator chooses whom to spawn from each entry's `name` and `description`, write those to say what the agent is good at.